**Two apps share one workspace, and only one should run under Enterprise Frontier Safeguards. How do I separate them?**

Give each app its own workspace. Enterprise Frontier Safeguards (EFS, in beta) is a workspace-level setting on Claude Models on Google Cloud (Anthropic managed), and once it's on, it applies to every request to every model in that workspace.

Two kinds of workspace are off limits. The Default Workspace can't use EFS at all. An existing workspace on **Legacy ZDR** can't select the **Enterprise Frontier Safeguards** card in the Claude Console, so an organization with a Legacy Zero Data Retention arrangement creates a new workspace and selects that card during creation. Decide the split before setup, because some setup choices can't be undone.